**Provisioning a staging workspace in two Admin API calls**

An infrastructure script that gives a team its own Anthropic workspace does two things in order: it creates the workspace, then it puts a person in it. The order matters because the second step needs the `id` produced by the first. Note the spelling of the role, `workspace_developer`, passed as `workspace_role`. With the Claude Admin API in the Python SDK (August 26, 2026 releases and later), the calls are `workspaces.create()` and `workspaces.members.add()`:

```python
ws = client.beta.organization.workspaces.create(name="Staging")
client.beta.organization.workspaces.members.add(
    ws.id, user_id="user_...", workspace_role="workspace_developer"
)
```